Eleven people in a logistics company's Claude Enterprise organization have asked for the same connector from the connector directory, and Marta, the IT administrator, has decided against it. She dreads turning them down one by one.

One call to the Claude API's Connectors API (beta) does it. The members' requests for one directory connector are gathered into a single Connector Request, and the Deny Connector Request endpoint denies every member waiting on it:

```
POST /v1/organizations/connector_requests/{directory_connector_id}/deny
```

Marta puts the connector's directory listing ID (prefixed `mcpd_`) in the path, authenticates with an Admin API key that has the `write:connector_requests` scope, and sends `anthropic-beta: ce-connectors-2026-09-16`. Each call covers one connector. The API is for Claude Enterprise organizations only, not for Claude Platform (Claude Console) organizations or those with HIPAA readiness enabled.